**I assumed Anthropic's help site had nothing specific for people in Europe or Australia who need to raise a safety issue or reach someone. Am I wrong?**

You are: the Claude Help Center (support.claude.com) has articles for this in its "Privacy and legal" collection. Users in the EU have an article titled "Designated point of contact for users in the EU". For Australia, there is "Report a Concern: Australian DIS Standard compliance", which is about reporting a concern regarding compliance with the Australian DIS Standard. A third article, "Online Safety Contacts", covers contacts for online safety. All three appear in the same collection's list of articles.